**At what point is the client assertion file read?**

*Our identity provider's JWT lands in a file. Does Anthropic's Python refresher load it once at import, or more often? And where does it go in the request?*

It is read each time a refresh request is built. In the Linked billing refresh sample (Claude Platform OAuth, beta), the client assertion is the JWT that authenticates your app to `auth.claude.com`:

```python
def client_assertion() -> str:
    return Path(os.environ["CLIENT_ASSERTION_FILE"]).read_text().strip()

request = {
    "grant_type": "refresh_token",
    "refresh_token": tokens.refresh_token,
    "client_id": CLIENT_ID,
    "client_assertion_type": JWT_BEARER,
    "client_assertion": client_assertion(),
}
```

These five fields go out as a JSON body. `JWT_BEARER` is `"urn:ietf:params:oauth:client-assertion-type:jwt-bearer"`, and `refresh_token` is the customer's stored token. The file read happens before the sample saves its hold, the `on_hold` flag that blocks a second send of the refresh token.